**Q: How does an Agent SDK run know it's finished? I've been hunting for some kind of "done" tool, and I also need the cost of the run.**

The signal is the absence of tool calls. The Claude Agent SDK loop (TypeScript or Python) ends when Claude produces a response that contains no tool calls. The SDK then yields a final `AssistantMessage` with the text response, followed by a `ResultMessage`. That `ResultMessage` marks the end of the loop and contains the final text, token usage, cost, and session ID, so read the cost there. A small number of trailing system events, such as `prompt_suggestion`, can arrive after it, so iterate the stream to completion.